The `max_uses` value on Claude's web search tool sets how many searches a single turn may perform in the Messages API. A search that fails still uses up one of them. As a sizing guide, a single-fact query typically takes 1–3 searches, and comparative or multientity research can take 10 or more. Managed Agents offers web search without this parameter.

```json
{"type": "web_search_20250305", "name": "web_search", "max_uses": 5}
```